**A scheduled run has stopped and is waiting**

If a Claude Code cloud scheduled task run halts partway, it may be waiting on a permission prompt. Go to the task's detail page, open the run, and respond there. Two example causes are repeated blocks that have hit the repeated-block thresholds, and an action covered by an ask rule. Both can occur even though the session is in auto mode, the permission mode in which a classifier model handles most approval decisions. The feature was formerly named routines and is in research preview.